Step 1 of the skill creation process in the skill-creator skill, from Anthropic's financial-services repository, is titled "Understanding the Skill with Concrete Examples." Its goal is a clear picture of how the skill will be used. The examples can come directly from the user, or they can be generated and then validated with user feedback. The step is skipped only when the skill's usage patterns are already clearly understood, and it remains valuable even when working with an existing skill. It concludes once there is a clear sense of the functionality the skill should support.